**`map(&:text)` one-liner raises NoMethodError**

*I assumed a Claude reply was just a list of text chunks, so my Ruby helper does `message.content.map(&:text).join`. It now dies with NoMethodError on some responses. Is the `anthropic` gem broken?*

Nothing is broken; the assumption is the problem. In the Anthropic Ruby SDK, `message.content` is an array of block objects that can belong to different classes, including TextBlock, ThinkingBlock and ToolUseBlock. Only a TextBlock responds to `.text`, and calling it on any other entry raises NoMethodError. Your one-liner survives only when every block happens to be text.

Check each block's type before reading it. The `.type` value is a Symbol, so compare with `:text`:

```ruby
message.content
  .select { |block| block.type == :text }
  .map { |block| block.text }
  .join
```